**The `multiagent` field in Claude Managed Agents**

`multiagent` is a parameter of `client.beta.agents.create` in Claude Managed Agents (beta). Setting its `"type"` to `"coordinator"` makes the new agent a coordinator, an agent that hands work to specialist agents. Its `"agents"` list is the roster: the IDs of specialists created earlier, optionally alongside an advisor entry that names a model the coordinator can consult. In the Python SDK example below, the three specialist variables hold IDs returned by previous `client.beta.agents.create` calls.

```python
coordinator = client.beta.agents.create(
    name="Proposal Writer",
    model="claude-opus-5",
    system="You assemble tailored sales proposals.",
    tools=[{"type": "agent_toolset_20260401"}],
    multiagent={
        "type": "coordinator",
        "agents": [
            prospect_researcher,
            case_study_picker,
            pricing_modeler,
            {"type": "advisor", "model": "claude-opus-5"},
        ],
    },
    betas=["managed-agents-2026-04-01"],
)
```